**Unfamiliar keys in a board-game helper's pull request**

While reviewing a colleague's change to a board-game rules helper, a developer spots `strict` and `defer_loading` inside a tool definition. She knows only `name`, `description`, `input_schema` and `input_examples`, and she flags the new keys as probable mistakes.

They are valid. On the Claude API, any single tool definition in the `tools` parameter can carry optional properties beyond the core fields. These include `cache_control`, `strict`, `defer_loading` and `allowed_callers`. The list is not exhaustive; Anthropic's documentation gives the full set under "Tool definition properties".

One exception matters if the helper later gains computer use or browser use. Those are client toolsets, single nameless entries that declare a fixed set of member tools. A toolset takes `cache_control` and `allowed_callers` on the entry, while `defer_loading` is set for each member.